When a chart or diagram appears in the middle of Claude's reply, next to the text that explains it, and no side panel is involved, it is one of Claude's inline visuals. Compared with Artifacts, this kind of visual is the lighter option, since it lives in the conversation itself as part of the answer. During the beta, users on any plan can get these visuals in the Claude desktop apps and on claude.ai web, though not yet on mobile.